Looking through logs, a data analyst notices that one helper agent in her company's assistant only ever runs straight after another, and she wonders whether they are really two jobs. The support-desk example in anthropics/single-agent-loop-kit contains a matching case. Its audit of 2026-10-08 gave the orders subagent the verdict `merge:shipping` and the shipping subagent `merge:orders`, both with high confidence.

Two things supported the merge. Shipping never runs without orders right before it: the coupling map showed orders -> shipping in 96 of 96 shipping traces. Shipping also needs the tracking id that orders returns, with `shipping.md:3-4` cited as evidence. The plan describes the shipping verdict as the same pair seen from the other side.